To keep your own mounts populated through a Docker Compose upgrade of self-hosted Claude Managed Agents from 0.15.0 or earlier, leave the name of each directory on the host alone. Docker mounts an empty directory when that host path is renamed. The paths that do move are those inside the container: `/etc/cma-onprem/` turns into `/etc/cma-server/`, and `/run/cma-onprem/` turns into `/run/cma-server/`. The first colon tells the two apart in a `volumes:` line, since whatever precedes it is the host path and the container path follows it.